"Unexpected value(s)" opens the error message that the Claude API sends when a request names an invalid beta, or a beta that the organization can't access, in the `anthropic-beta` header. The rejected value follows in backticks. For a request that sent `invalid-beta-name`, the full text of the `400` error's message reads:

```text
Unexpected value(s) `invalid-beta-name` for the `anthropic-beta` header. Please consult our documentation at platform.claude.com/docs or try again without the header.
```

The second sentence offers two ways forward: check the documentation, or retry with the header removed.